Claude for Teachers, Anthropic's offering for verified K-12 educators in the US, includes three things. The first is premium Claude capabilities. The second is a library of teaching skills. The third is a link to evidence-based curricula, which are mapped to standards in all 50 states. Anthropic's changelog says that educators who are verified get Claude for Teachers free.